**The LogRocket plugin for Claude Code is just one catch-all query tool, right?**

No, it provides six tools. One of them, `use_logrocket`, does take broad natural language queries, but the other five have narrower jobs. The full set in the LogRocket plugin for Claude Code is:

- `list_organizations`
- `list_projects`
- `use_logrocket`
- `find_sessions`
- `watch_sessions`
- `build_metric`

The two list tools discover your LogRocket resources, the two session tools filter and examine sessions, and `build_metric` queries analytics data directly.